**Last checked 6 of 9 sessions** is an example of the count that the risk detection page shows on a self-hosted Claude Managed Agents server when some sessions weren't reviewed. The page doesn't say which ones. To get their names, search the server log for `call failed`, `no usable reply`, `session not reviewed`, and `session left out`. A session is left out if it's too large or the check reached a limit. When the gap grows, the server might have lost access to the model.